To free up room in Claude Code's context window (the text the model can hold at once) while keeping a summary of the conversation so far, run `/compact`, adding focus instructions if you want them. If you would rather discard the conversation history entirely and begin again, the command is `/clear`, whose aliases are `/reset` and `/new`. Clearing removes only the history; the project memory kept in `CLAUDE.md` remains in place.